**Working inside the record: Zingage and the EMR**

A home care agency's electronic medical record (EMR) holds its caregiver profiles, schedules, shift notes, and visit documentation. Every interaction, schedule change, and incident must be documented there correctly for audit readiness and fraud prevention. Anthropic's case study on Zingage, an AI agent platform for home care built on Claude, says that before Zingage this work fell on already-strained staff. In the same period, overnight client calls waited in voicemail until morning, and missed shifts with no notice (no-call, no-shows) often came to light only when a family called to ask where the caregiver was.

Zingage addresses this by operating inside the agency's EMR. Its agents read caregiver profiles, write shift notes, update schedules, and post visit documentation directly. The agency's workflows and audit systems can see each action immediately, because no synchronization layer sits in between to add errors or delays.

Acting directly in production raises the stakes. The platform handles protected health information and operates under HIPAA requirements, and actions such as updating medical records, committing caregivers to shifts, and flagging potential abuse incidents are irreversible. CEO Victor Hunt said Zingage is not integrating a chatbot but deploying agents "that take consequential action in production systems."

One owner's experience shows such a write in practice. Shortly after losing her Director of Operations, she discovered a new overnight shift that her team had not entered. A client had called after hours for help, and Zingage had answered, located a qualified caregiver, confirmed availability, and written the shift directly into the EMR. The agency gained twelve billable hours, and the owner was not woken up.